**Checking my memory: Zoom puts the webhook signature and its timestamp in two separate HTTP headers, correct?**

Correct. The webhook verification reference in the partner-built Zoom plugin (anthropics/knowledge-work-plugins on GitHub) names two headers used for signature verification:

| Header | Description |
|---|---|
| `x-zm-signature` | Request signature |
| `x-zm-request-timestamp` | Request timestamp |

The plugin's Node.js example reads them as follows:

```javascript
const signature = req.headers['x-zm-signature'];
const timestamp = req.headers['x-zm-request-timestamp'];
```

You need both values to verify that a request is from Zoom. The timestamp becomes part of the message that you hash with your webhook secret token, and the signature is the value that your computed result must match.